**Which picture formats Claude accepts in a request**

Four picture formats can be sent to Claude through the Messages API: JPEG, PNG, GIF, and WebP. Before building a vision request, check that the image is in one of them. In the API, each format is identified by its media type string. JPEG is `image/jpeg`, PNG is `image/png`, GIF is `image/gif`, and WebP is `image/webp`.